To follow how his agent's remembered notes were revised, Kwame, a QA engineer at a game studio, had been copying them into a spreadsheet every evening. He would rather ask the API for the revisions directly.

Memory versions, a beta resource nested under memory stores in the Anthropic TypeScript SDK, are reachable with two read methods. `client.beta.memoryStores.memoryVersions.list(memoryStoreID, { ...params })` calls GET /v1/memory_stores/{memory_store_id}/memory_versions and returns a `BetaManagedAgentsMemoryVersionsPageCursor`. For one particular version, `client.beta.memoryStores.memoryVersions.retrieve(memoryVersionID, { ...params })` calls GET /v1/memory_stores/{memory_store_id}/memory_versions/{memory_version_id} and returns a `BetaManagedAgentsMemoryVersion`.

```ts
const versions = await client.beta.memoryStores.memoryVersions.list(memoryStoreID, { ...params });
const version = await client.beta.memoryStores.memoryVersions.retrieve(memoryVersionID, { ...params });
```

Kwame should watch the first argument: listing starts from the store's ID, and retrieving starts from the version's ID.